**Q: After a detour through Claude Opus 4.7, which version of the request goes to the main model: the adapted one or the original?**

The original. Claude Opus 4.7 rejects `role: "system"` messages, so its request omits them and moves their content to the top-level system prompt and tools. Back on a model that accepts them, send the full stored history with the original system prompt and tools. Otherwise the request can fail the prefix check, which ties each thinking block to the `system`, `tools`, and messages before it, and get a 400 error. On the Claude API, the temporary changes are safe on models without preserved thinking, such as Claude Opus 4.7, because the check skips those models and their blocks.